A platform administrator at a car rental chain wants a health board that shows whether each agent run is working, waiting or finished. She currently guesses from how long ago the last chat message appeared.

Managed Agents sessions on Amazon Bedrock record such changes as session events, which the beta List Events endpoint returns. Status types for the session are `session.status_running`, `session.status_idle`, `session.status_rescheduled` and `session.status_terminated`. The per-thread counterparts are `session.thread_status_running`, `session.thread_status_idle`, `session.thread_status_rescheduled` and `session.thread_status_terminated`. The group also contains `session.error`, `session.updated`, `session.usage` and `session.thread_created`.

Her board requests only the types that it displays, newest first:

```http
GET /anthropic/v1/sessions/{session_id}/events?order=desc&types[]=session.status_running&types[]=session.status_idle&types[]=session.status_terminated&types[]=session.error
```